Every Claude Code cloud session on Ingrid's servers shares one AWS key. She wants each session to get temporary access tied to the person who started it.

A wrapper script in a Claude Code self-hosted environment (public beta on Team and Enterprise plans) handles this. The runner starts it in place of the Claude Code binary. It reads the creator's stable Anthropic user ID from the session JWT, trades it for short-lived credentials through her own helper (`your-sts-helper` here), exits 1 if either step fails, and execs into Claude Code:

```bash
#!/bin/bash
CREATOR_SUB=$("$CLAUDE_RUNNER_CLAUDE_BIN" self-hosted-runner decode-token \
 | jq -re '.act.sub // "" | select(startswith("user:"))') \
 || { echo "decode-token: verification failed or no human creator" >&2; exit 1; }

creds=$(your-sts-helper assume-role --subject "$CREATOR_SUB") \
 || { echo "credential exchange failed" >&2; exit 1; }
eval "$creds"

exec "$CLAUDE_RUNNER_CLAUDE_BIN" "$@"
```

This version refuses bot and agent sessions, whose subject starts with `agent:`. Behind a self-hosted Agent Proxy, `decode-token` needs a runner that registers directly.